An estate attorney receives a forwarded file from a client's financial advisor. He saw none of the conversation that produced it and wants to know whether it claims to be a review of the plan.

If the file came from the estate-and-tax-brief skill in Anthropic's Claude for Financial Advisors plugin, the answer is near the top. The skill requires a short, plain-English standing note saying that the brief is a summary prepared to support the advisor's review, that it flags items to discuss with the household's estate attorney, and that it is not legal advice or a legal review of the plan. The note lives in the file because other people may read it without the surrounding conversation. The skill also treats estate, beneficiary and meeting-note data as confidential, so the brief carries what the review needs and nothing more.